Dressings, trays, sterile saline and ostomy supplies are coded with HCPCS A-codes once the note or supply record identifies the specific item dispensed. A high-throughput infectious-disease lab test takes a U-code when its order or result identifies the assay platform. A documented swab or draw performed by facility staff, and billed by the facility apart from the lab test, is coded as specimen collection. Claude checks for all three under the `procedure-coding` skill in Anthropic's anthropics/healthcare GitHub repository.